When `/claude-api migrate` targets Claude Opus 4.8 or Claude Opus 4.7, two model-specific rules come into play. First, it deletes the `temperature`, `top_p` and `top_k` parameters, treating them as a breaking parameter change for those two models. Second, it recommends `xhigh` as the starting value of `output_config.effort` if the code serves coding or agentic use cases. The command is the migration subcommand of the `claude-api` Agent Skill.